A warehouse reporting daemon logs the ID of every Claude message it receives. One day a response comes back in a shape the Rust types don't accept, and the developer still wants that ID in the log.

When a response doesn't match its type, the Anthropic Rust SDK (beta) returns a `CallError::Decode` error. Calling `unvalidated::<Message>()` on that error returns an `Option`, and the value inside lets the program read the response one field at a time.

```rust
match client.messages().create(params).await {
    Ok(message) => println!("{}", message.id),
    Err(CallError::Decode(error)) => {
        eprintln!("{error}");
        if let Some(message) = error.unvalidated::<Message>() {
            println!("{}", message.id()?);
        }
    }
    Err(error) => return Err(error.into()),
}
```

The two arms differ in access: a validated message exposes the field `message.id`, while the unvalidated one uses the method `message.id()?`, which can fail.